Not every key added to the environment variables of a Claude Code cloud environment takes effect. A cloud session defines some variables on its own as it starts, and for one of them the session's value wins over whatever you entered on the environment. Putting that key in your environment's list therefore changes nothing. The variable in question is `CLAUDE_AUTOCOMPACT_PCT_OVERRIDE`.